An internal-tools engineer at a courier firm, Aisha, has an empty frame on the dispatchers' support page and a freshly issued credential for the staff member. She needs the address to point the frame at and a way to pass the credential along.

The Zoom-hosted Cobrowse agent portal takes the agent's JSON Web Token (JWT) in the `access_token` query parameter. In the get-started guide of the partner-built Zoom plugin for Claude, the portal is loaded by assigning this URL to the iframe's `src`:

```javascript
const iframe = document.getElementById("agent-iframe");
iframe.src = `https://us01-zcb.zoom.us/sdkapi/zcb/frame-templates/desk?access_token=${token}`;
```

Because the token is part of the URL, Aisha sets `src` only after her token server has replied. The `token` here is the agent JWT, requested with `role: 2`, and the backticks make JavaScript insert its value into the address.